**Two credential suppliers, `azure` and `oauth_exchange`. Which one can carry the end user's identity to my model gateway? (Self-hosted Claude Managed Agents server.)**

Only `oauth_exchange` can. With that supplier, the server calls an HTTP callback that you build before it gets a token, and the request includes a `principal`: the caller that created the session. Your callback can use it to produce an assertion (a signed statement, usually a JSON Web Token) for that user.

The `azure` supplier has no such step. Its Microsoft Entra ID token is issued to the server's own Azure identity and names no person, so the gateway sees the same identity whoever started the session. Whenever the gateway must know which person is calling, set `inference.credentials.supplier` to `oauth_exchange`.